supersql-connect-database is the skill in the Supersql Claude plugin devoted to database connection strings that work. Its scope, per the listing, is Postgres hosted on PlanetScale, Supabase, Neon, AWS RDS or a person's own server. Topics include the direct address or the pooler, TLS, a role that can only read, and connection errors.